An LLM gateway service is the option to consider when Claude Code has to work with a proxy that demands advanced authentication, such as NTLM or Kerberos. Choose a gateway that supports the authentication method your proxy uses. Basic authentication is a simpler case, which Claude Code handles through credentials placed in the proxy URL.